The Video Creation Skills plugin for Claude makes product demos by recording from the user's own software. Its marketplace listing names three places that a demo can be recorded from: a web app, a macOS app or a terminal. Product demos are one of several video types that the plugin produces, alongside concept explainers, tutorials, launch clips and 9:16 reels.